**Getting the checks you meant to run**

Marcus saved an experimental plugin catalog as `.claude-plugin/catalog-next.json`. When he checks it from his shell, the tool treats it as the description of a single plugin, which isn't what he wrote.

The folder and the name together explain this. Claude Code's `claude plugin validate` command treats any file in a `.claude-plugin` directory as a plugin manifest unless the file is named `marketplace.json`. The fields inside the file don't decide the type there.

The way to pick the checks yourself is the file name. Call the file `marketplace.json` to get the checks for a marketplace, the catalog people install plugins from. Call it `plugin.json` to get the plugin manifest checks. Marcus copies his experiment to a scratch folder under the marketplace name and validates that copy:

```bash
claude plugin validate scratch/marketplace.json
```